Two designers at a health company disagree about a notice they each read before moving their projects. One remembers different phrasing from the other, and their administrator wants to find out whether both saw the same text.

For HIPAA organizations, the Compliance API activity feed (`GET /v1/compliance/activities`) records a `design_project_statement_accepted` activity when a member chooses to move Claude Design projects to claude.ai artifacts after being shown a statement about the move. Its `statement_id` field, a string such as "one-2026-11", identifies which statement it was. New wording gets a new value.

The administrator filters with `activity_types[]=design_project_statement_accepted`, finds each designer's activity by its `actor`, and compares the two `statement_id` values. Because reworded text never keeps the old identifier, matching values mean the two designers were shown the same wording.